**Q: I operate Claude Code's self-hosted runner. Can I rotate its secret without restarting, and is there any way to see why a runner has stopped polling?**

Claude Code 2.1.347 added both. Secret rotation works without a restart, because the orchestrator picks up a new secret from `--environment-secret-file`.

For a runner that isn't polling, check the health endpoint:

```
GET /healthz
```

The release added `connected` and `last_error` to it, which show why a runner isn't polling. It also added two signals for low memory on Linux: a warning in the log and two gauges in `/metrics`.